**Continuing to work while Claude Code agents run**

A person using Claude Code interactively does not need to wait for a newly started agent to finish before carrying on with their own work. The reason is a default behavior: background execution for agent spawns. It covers agents spawned in interactive sessions, with one exclusion, since spawns that are teammates are not part of the background default.